A commodity manager learns that a resin vendor might be behind a run of rejects, though the investigators are unsure and another cause ranks higher. She would still like to look at other vendors without implying that this one has been proven at fault.

The claude-for-manufacturing plugin handles this in its supplier-caused flag contract. Two fields describe how strong the determination from `root-cause-capa` is. `confidence` takes `high`, `medium` or `low`, and `is_leading_candidate` says whether this was the top-ranked causal chain or a lower one. When `confidence` is `low`, or when `is_leading_candidate` is false, `supplier-quote-request` degrades instead of blocking. It proceeds as an exploratory alternate-source search and labels the work that way, not as a response to an established supplier failure. Either condition is enough, and the flag still needs `approval_state: approved` before any sourcing starts.